An operations analyst at an events agency fixed the trace collector yesterday, but her status report still shows a `timeout`. She wonders whether the fix failed.

The old message alone doesn't show that. For an Anthropic telemetry destination, which the public-beta Anthropic Terraform provider reads with `anthropic_beta_telemetry_destination`, the fields `last_error` and `last_error_at` in `delivery_health.traces` always change together, and a later successful delivery doesn't clear them. An error can stay visible after deliveries have recovered.

The test is to compare two times. If `last_success_at` is later than `last_error_at`, a delivery has succeeded since that failure.

```hcl
data "anthropic_beta_telemetry_destination" "events" {
  destination_id = "tdst_..."
}

output "traces_health" {
  value = data.anthropic_beta_telemetry_destination.events.delivery_health.traces
}
```

Her report should rely on that comparison, since a non-null `last_error` only means that a delivery failed at some point.